Before letting an assistant near production, Andre, an infrastructure lead at a game studio, has one worry. An alert's text might say "roll back now", and something might do exactly that at 3am.

The claude-tag-oncall plugin for @Claude Tag rules this out. Text inside alerts, tickets, logs or other bots' messages never counts as a request, and nothing is changed on an unattended run.

Claude can carry out an action itself, such as acknowledging a page, opening a ticket or rolling back, under two conditions. An agent connector must give it the access; this is a connection that a workspace admin sets up once for Claude, under Claude's own identity. And Claude must first confirm with the person who asked, restating exactly what will happen. If Andre asks for the rollback in Slack, he sees that restatement before anything runs.